`tools/call` in the Model Context Protocol (MCP) can use two mechanisms one after the other when it supports both Multi Round-Trip Requests (SEP-2322) and the Tasks Extension. As described in SEP-2663, created 2026-04-27, the server first sends one or more `InputRequiredResult` exchanges to collect input synchronously. It then returns a `CreateTaskResult`, a task handle that hands the work off to asynchronous execution. SEP-2663 has Final status and serves as a historical record, so later changes are found in the current specification.